**Q: My SEP was already accepted, so it's automatically in the March 2027 MCP release, right?**

Acceptance alone isn't enough. A Specification Enhancement Proposal (SEP) for the Model Context Protocol that was already accepted stays accepted, but it must be Final and merged by the soft freeze date to be included in the release targeted for March 30, 2027. The soft freeze falls 2.5 months before the release, and it is also when the Core Maintainer review window for that release closes. You can find the exact milestone dates and the SEPs targeted for the release at https://voting.modelcontextprotocol.io/p/releases/2027-03-30, and the scheduled review meetings at https://voting.modelcontextprotocol.io/p/agenda.